**Aren't dynamic workflow runs in Claude Managed Agents a black box? I never wrote a workflow myself, so I figure that trial and error on the prompt is my only way to make a run faster.**

They aren't a black box. You didn't write the workflow because the agent did, and you can read what it wrote. A workflow run is the background job in which the agent runs many agents in phases, and the agent-written workflow is what sits behind it.

Read that workflow before you change anything. The order is the same whether your goal is a cheaper run, a faster run or better results. In your case, open the workflow the agent produced for the slow run first, and decide on prompt edits afterward.